A helpdesk technician set `CLAUDE_CODE_ACCESSIBILITY=1` for an employee who uses a screen reader, reasoning that the name sounded right. The employee reports that Claude Code still has spinners and arrow-key menus.

That variable is a separate, unrelated Claude Code setting. It keeps the terminal cursor visible for screen magnifiers, and it does not turn on screen reader mode, the mode that produces plain, sequential, labeled text. The technician should use one of the three real methods, all of which need Claude Code version 2.1.181 or later. Running `claude --ax-screen-reader` covers one session. Setting `CLAUDE_AX_SCREEN_READER=1` covers every session in a terminal. Adding `"axScreenReader": true` to `~/.claude/settings.json` makes the mode permanent.